When a legal team has a pile of documents and needs the same questions answered for each one, the useful result is a spreadsheet: documents as rows, data points as columns, and each cell traceable to the words it came from. M&A diligence is the main case ("review these 200 target contracts for change-of-control, assignment, and MAC clauses"), though lease portfolio reviews and vendor contract audits fit the same shape. Anthropic's `anthropics/claude-for-legal` repository on GitHub handles this job with the `tabular-review` skill in its `corporate-legal` plugin.